**How to prepare for Part 4 of the commercial-legal cold-start interview**

Part 4 of the cold-start-interview skill, in the commercial-legal plugin of Anthropic's claude-for-legal GitHub repository, collects seed documents: the team's templates and its signed agreements. The skill calls this the most important part of the interview, since the aim is to see what a team actually signs and not only what it says its standard is. The steps below follow the order in which the skill tells Claude to ask.

1. **Identify where fully executed contracts live.** This question comes before any request for documents. The deal-debrief and renewal-watcher agents run weekly sweeps of that location to find recently signed agreements and upcoming cancel-by dates.

2. **Have the right detail ready for your storage type.** For a CLM (contract lifecycle management system), Claude records the system name and what the "executed/signed" status is called there. For Drive or SharePoint, it records the exact folder path or shared link. If contracts are scattered with no single location, it notes "manual upload," and the agent then prompts the attorney each time it runs.

3. **Gather your standard templates.** Claude asks for these first. They are your own paper for the agreement types you use most, and they show the starting position before negotiation.

4. **Gather recent signed agreements.** The second request is for 5-10 of them. More is better, and 20 gives a clearer pattern of where positions actually land. A user with fewer than five shares what is available. Teams with a CLM or good contract visibility should aim to cover the agreement types they described in Part 1 of the interview.